The `--cwd` flag of `claude agents` scopes the session list in Claude Code's agent view to one project. Agent view is the research-preview screen that lists background sessions, meaning Claude Code conversations that run with no terminal attached, and shows which ones need input. The `claude agents` command began accepting `--cwd` in Claude Code v2.1.141, after agent view itself was introduced in v2.1.139.